# Design Note: Reminding Claude About Leftover Work at Stop in Claude Code

**Goal.** When the main Claude Code agent finishes responding, a `Stop` hook should ask Claude to summarize any background tasks and scheduled wakeups that remain.

**Output channel.** The reminder isn't an error, so the hook returns it in `hookSpecificOutput.additionalContext`:

```json
{
  "hookSpecificOutput": {
    "hookEventName": "Stop",
    "additionalContext": "List the background work still pending"
  }
}
```

Claude gets the text and keeps working. The terminal transcript prints it after the prefix `Stop hook says:`. To avoid repeating the reminder, the hook returns nothing when `stop_hook_active` is `true`, meaning a stop hook already continued the turn.

**Naming tasks.** Entries in the `background_tasks` input array don't share every field, so the hook picks a detail by `type`:

| Field | Present only for |
| :- | :- |
| `command` (1000-character cap) | `shell` tasks, and `monitor` tasks that run a command |
| `agent_type` | `subagent` tasks |
| `server`, `tool` (MCP server and tool names) | `monitor` and `MCP task` tasks |
| `name` | `workflow` tasks |

**Naming wakeups.** The `session_crons` array holds the session-scoped wakeups created through `CronCreate`, `ScheduleWakeup`, and `/loop`. Each has an `id`, a `schedule` written as a cron expression such as `0 9 * * 1-5`, a `recurring` flag, and the `prompt` submitted when it fires. The hook reports `recurring: false` entries as one-shot, since their schedule encodes a single fire time, and `recurring: true` entries as firing on every match. A `prompt` is limited to 1000 characters, so text containing the `… [+N chars]` marker is flagged as clipped.